The value `reading_basis: general_note` is how the customer-inquiry-intake skill in Anthropic's Claude for Manufacturing plugin records a tolerance taken from a general note on a drawing. If "Unspecified tolerances ±0.005 in" is printed on the drawing, applying it to a feature with no callout counts as reading the drawing, not as inferring. The note is cited beside the feature, and the entry carries:

```
reading_basis: general_note
```